**Q: Once the conversation has been compacted, isn't the earlier detail simply gone? I don't see how notes would help within the same session.**

Compaction, which replaces the conversation with a summary, can lose obscure specifics. The Claude API's memory tool writes to external storage outside the context window, so saved notes can be read back afterward. The Claude Cookbook's run with clearing, compaction and memory all active (March 20, 2026) showed this. The research agent began by viewing `/memories`, read the first batch of four review files, and saved `/memories/batch1_notes.md`. Compaction fired at turn 5. At turn 6 the agent viewed `/memories/batch1_notes.md` again, bringing about 2,370 tokens of its notes back into context.

Memory is only as good as what the agent chose to save. That run used the betas `context-management-2025-06-27` and `compact-2026-01-12`.